**Q: My chat app only summarizes the conversation once Claude's context fills up. Is there a way to get that summary ready earlier?**

Yes. The Claude Cookbook recipe "Session memory compaction," published January 16, 2026, describes a pattern called instant compaction. Session memory is a summary of the conversation so far, and compaction means replacing the long history with that summary. Instant compaction generates the session memory proactively, in the background, as soon as the conversation reaches a soft token threshold. It doesn't wait for the context to be full.

The recipe implements this by hand with the Anthropic Python SDK and `claude-sonnet-4-6`. Its `InstantCompactingChatSession` class starts building the first summary at 7500 tokens by default, well before its 12000-token compaction point.